**Different models, one running total**

Picture three threads in a single Claude Managed Agents (beta) session, two served by one model and the third by another, plus an advisor that gets consulted along the way. The platform prices each thread's usage at the list rates of the model serving it and prices advisor calls at the advisor model's rates. Every one of those costs lands in one pool. That pool is checked against the multiagent session's shared budget, since per-thread caps do not exist.